**Three ways to end Enterprise Frontier Safeguards for a customer, and the traces they leave**

A platform that offers Enterprise Frontier Safeguards (EFS) to its own customers will at some point stop serving one of them under the program. Three actions cover that job: the platform can move the customer's traffic, remove the customer's eligibility mark, or delete the customer's user profile. The user profile is the per-customer record whose `programs.efs` field (`Programs.Efs` in the C# and Go SDKs) reports the customer's EFS status.

*Moving traffic.* Anthropic can withdraw a customer's approval and then refuse that customer's requests in a workspace that has EFS turned on. When `programs.efs.status` reads `rejected`, the platform's response is to move that customer's traffic off EFS. The exception is a customer who gets zero data retention (ZDR) instead of EFS. For that customer, the rules for stopping ZDR apply in place of this response.

*Removing the eligibility mark.* After the platform removes the mark, a `programs.efs` value of `null` is expected. Python and Rust show it as `None`, Ruby as `nil`, and Java as `Optional.empty()`. The same empty value on a customer whose mark the platform never removed is a different case, in which the customer has no status and the platform needs to troubleshoot.

*Deleting the user profile.* A deleted profile can no longer be read. If a handler for the `user_profile.program_status_updated` webhook event retrieves the profile named in `data.user_profile_id` and receives a 404 error, the profile was deleted. Organization webhooks, which carry that event, are available only on Claude Platform.

Coming off the eligibility list does not by itself require any of these actions. A customer who was eligible when the platform first served them with EFS stays eligible unless Anthropic says otherwise.